A news desk has a Rust bot that digests council reports for reporters. The report is uploaded, the instruction is known, and the developer is unsure how to put the two together: as two separate messages, or as one.

One user message holds both. With the Files API in the Anthropic Rust SDK, `MessageParam::user` takes an array of content blocks, the individual pieces of a message. The first block points to the uploaded file and the second holds the instruction.

```rust
use anthropic::types::messages::{ContentBlockParam, DocumentBlockParam};

let question = MessageParam::user([
    DocumentBlockParam::from_file_id(&file.id).into(),
    ContentBlockParam::text("Summarize this report."),
]);
```

The document block is converted with `.into()` so that it sits in the array next to the text block, which `ContentBlockParam::text` builds directly. The `file` variable comes from `client.files().upload(upload).await?`, and `file.id` identifies the council report.